# Questions and answers: prototypes for MCP proposals

A Specification Enhancement Proposal (SEP) is the design document used to propose a change to the Model Context Protocol (MCP). The Core Maintainers review it and decide whether it is accepted.

**Can a SEP be accepted on its written design alone?**
No. A working prototype has to exist first. A design document without code does not meet the requirement, and pseudocode alone does not either.

**Which forms does a prototype take?**
There are four: a reference server or client, integration tests exercising the proposed behavior, a standalone proof of concept covering the key mechanics, or an implementation in an official SDK kept as a branch or fork.

**How polished must it be?**
Production quality is not demanded. Reviewers should be able to run it by following setup instructions that come with it.

**What should running it reveal?**
It should confirm that the core functionality works the way the SEP says, and that the API design is both practical and ergonomic. It should also expose edge cases and problems that arise in implementation.

**Is a good prototype enough for acceptance?**
It is one of several inputs. The Core Maintainers also look at how the MCP ecosystem benefits, whether the community supports the proposal and has reached consensus, and how well it matches the roadmap and the design principles.

**Does the requirement depend on who sponsors the SEP?**
It does not. The sponsoring group is either the working group whose scope covers the SEP, approving it through its decision-making process, or the Core Maintainers. The same review and the same acceptance requirements apply on both paths.